An analyst at an investment firm has an 800-page financial report and a list of questions about it. Her first idea is to paste the whole report into one prompt for Claude each time she asks something, and she wonders whether there is a better way to build the tool her team wants.

The technique that fits is Retrieval Augmented Generation (RAG). RAG is a way of working with large documents when using Claude. The entire report does not go into a single prompt. For each question, the application finds the most relevant sections of the report and includes only those. A question about risks brings in the pages on risks, while a question about the company's outlook brings in different pages. Claude then answers from that smaller, targeted selection of text.